**Turning a gift pyramid into an artifact**

An artifact is the form that a Claude app user can ask Claude to convert an inline gift pyramid into for use with other people. The pyramid shows the gifts and qualified prospects a fundraising campaign needs at each tier. As an artifact, it can be brought into a live feasibility conversation, where the user drags the campaign goal while stakeholders watch the prospect requirements move.